**Q: If collaborating agents can act unpredictably, I assume the fix is to give each one very strict instructions. True?**

A: Anthropic's "Building Effective AI Agents" guide points the other way. It says that success with collaborative multi-agent systems, in which agents coordinate as peers, requires frameworks for collaboration rather than strict instructions. Such a framework defines three things: the division of labor, the problem-solving approaches and the effort budgets. The guide adds two further challenges for these systems. Agents have to be prevented from bouncing tasks indefinitely, and the system needs robust conflict resolution mechanisms.